About 25 leads is the cap on note reading in Anthropic's small-business plugin when it triages HubSpot leads, a limit meant to keep API calls from flooding. The leads chosen are the highest on a provisional score calculated without note keywords; if fewer than 25 have notes, all with `num_notes` > 0 are read. One page of the newest notes per lead is enough, and an urgency keyword match adds +15 on re-scoring. Notes left unread beyond the cap must be reported in the caveats, not described as containing nothing. These rules belong to the lead-triage skill's note-body fetch.